**I heard the Lua LSP plugin for Claude Code is just autocomplete. True?**

No, code completion is only one of its features. Lua LSP integrates the Lua Language Server with Claude Code, and its Claude marketplace listing names five features together: go-to-definition, code completion, type checking, diagnostics and hover documentation. Go-to-definition locates the place where a function or variable is defined. Type checking and diagnostics report problems in the code, while hover documentation supplies the documentation for a symbol. Completion, the part you heard about, suggests code. Beyond those five, the listing also mentions reference finding, symbol renaming, code formatting and syntax validation.